**Planning memo: who owns which part of the Claude Opus 5.6 history work**

Our support product moves its Messages API services from Claude Opus 4.7 to Claude Opus 5.6, where conversations must be append-only. The API enforces this with a prefix check: whenever a thinking block is sent back, the `system` prompt, `tools`, and messages before it must be unchanged. Claude Sonnet 5.6 has this rule too, and a conversation that changes models midway must keep its earlier turns intact.

The five preparation steps are assigned as follows.

**Backend team, steps 1 to 3.** Locate each place that edits earlier content, substitute the matching append-only pattern, and send every thinking block back in its original position. Two patterns retain prompt cache hits. Changed instructions become an appended `role: "system"` message, on a platform that supports it. Tool additions and removals go in a system message, which is in beta and requires the beta header for the platform. Timing matters for the first pattern: Claude Opus 4.7 lacks support for these appended messages, as do Claude Opus 4.6, 4.5, 4.1, and Claude Sonnet 5. It ships together with the model switch.

**Integrations team, step 4.** Pin the tool lists used with the MCP connector (beta). If a list is unpinned and the MCP server's tools change, a Claude Opus 5.6 request can fail the check.

**QA, step 5.** Run the prefix check test on Claude Opus 5.6 to catch missed edits. A run on Claude Opus 5.5, a possible start for services already on that model, would cover neither MCP tool lists nor progress updates, the `thinking` blocks holding text between tool calls.

**Open item.** One internal tool lets the Claude Agent SDK manage its history. Its owner will determine whether the check affects it.